A staging workspace is about to share the AWS KMS key that a production workspace already uses on Claude Platform on AWS, and the key's policy lists workspaces. Ahead of attaching the key under CMEK (customer-managed encryption keys), gather two values for staging: its compartment ID and its workspace ARN. Add staging to whichever lists the policy contains. The ARN belongs in each `aws:SourceArn` array, while the compartment ID belongs in the `StringEquals` entry.